**Test plan: confirming how a `read_only` memory store behaves**

*System under test:* a self-hosted sandbox for Claude Managed Agents (beta), with a memory store attached using `read_only` access.

*Background.* Anthropic hosts memory stores and their version history even when you self-host. The worker (the process serving the session) keeps a working copy under `/mnt/memory/` in your sandbox and syncs changes back to the hosted store. With `read_only` access, uploads are blocked, but the local copy is not locked.

| # | Action | Expected result |
|---|---|---|
| 1 | Agent calls `write` or `edit` on a file in the store's directory | The tool refuses |
| 2 | Send a write to the memory store endpoints with the session's `secret`, its per-session credential (`Secret` in C# and Go) | Rejected |
| 3 | Agent changes the same file with a `bash` command | The local file changes |
| 4 | A custom tool or MCP server served from the sandbox changes the file | The local file changes |
| 5 | Check the hosted store after tests 3 and 4 | Nothing was uploaded |
| 6 | Read the file in a later tool call of the same session | Altered content appears; the worker has not restored it |
| 7 | The hosted store gains a new version of that file while the session is still served | The next sync overwrites the local file with that version |

*Hardened configuration.* If tests 3 and 4 are unacceptable for your agent, close both routes. Disable the `bash` tool for that agent, and give it no custom tools or MCP servers that write to the sandbox's filesystem. Doing only one of these leaves the other route open.